Before letting her brother connect a trading plugin to Claude, Hannah had one worry: could it place an order by mistake, move his coins, or ask for the keys to his wallet?

The plugin in question was Coinversa Pulse, which gives Claude live Hyperliquid market data. Its marketplace listing says it has over 100 tools and that all of them are read-only. In Coinversa's words, it "never places trades, never touches funds and never asks for wallet keys." The listing adds a second limit that Hannah repeated to her brother: "Market data and analytics only, not investment advice." He could use it to look at positions, liquidations and trader records, but any trade would remain his own decision, made outside Coinversa Pulse.